**Review of a customer onboarding runbook: EFS with a customer-held bucket**

A platform team submitted this draft for a customer who holds their own bucket and key under Enterprise Frontier Safeguards (EFS) on Claude Platform. The customer already has a linked workspace, meaning a workspace tied to that customer's user profile.

1. Send the customer the review copy of the Amazon S3 Terraform file to run.
2. Attach the bucket as `safeguards_storage`.
3. Send a test request through the workspace.
4. Attach the customer's key.

**Overall.** The draft covers the three things this setup configures: the customer's bucket, the customer's key and the linked workspace. The details and the order need changes.

**Missing check.** Confirm first that the workspace is not on Legacy zero data retention (Legacy ZDR). EFS can't be turned on for such a workspace. In that case, create a new linked workspace and move the customer's traffic to it.

**Step 1.** The published copies of the seven-role CloudFormation template and Terraform file are for review only, and they show each role's full policy. The customer runs only the file that comes from the **Connect storage** dialog box.

**Step 2.** This Admin API request is incomplete. The same request must turn off Anthropic Human Review and set `transcripts_storage` to the same bucket as `safeguards_storage`, using a credential that can attach storage. Add a branch for `baa_confirmation_required`: if the request returns it, create a new linked workspace in the Claude Console instead.

**Steps 3 and 4.** This order blocks approval. When a customer uses a key, no request may go through the workspace until the key is attached, and that includes test requests. Attach the key in the step 2 request or in a later one, and run the test only afterward.